A team lead at a logistics firm is stuck between two complaints. Her developers say that approving each step of a coding agent wastes their day. Her security colleague says that turning the approvals off is reckless.

Both describe the speed-versus-safety tradeoff in agentic coding, as Anthropic laid it out on August 7, 2026. Reviewing every command keeps a human in the loop, but that oversight becomes the bottleneck once sessions stretch to hours or multiply in parallel. Skipping permission checks entirely is faster, and it is also how prompt injection, scope drift and the occasional deleted production resource get through.

Anthropic says that auto mode in Claude Code closes most of that gap. In auto mode, a classifier evaluates each action and blocks those that look potentially harmful, so the user does not approve every command. The claim is "most of that gap", which is not all of it.